**Q: How often should an agent harness remind Claude Fable 5.1 to batch its independent tool calls? Once at startup seems like plenty.**

For long agent loops on Claude Fable 5.1, send it repeatedly. Deliver the parallel-calls instruction as a turn-scoped system message, meaning a system message scoped to that turn, after each round of tool results.

The instruction itself asks for independent calls to be made together, for example:

```text
If you intend to call multiple tools and there are no dependencies between the tool
calls, make all of the independent tool calls in parallel.
```

Keep the companion rules with it: calls whose parameters depend on earlier calls run sequentially, and Claude never uses placeholders or guesses missing parameters.